An engineering director assumes that once IT has deployed its Claude Code policy, nobody can relax the limits on Claude's shell commands. Then an engineer mentions that he made a blocked tool work by editing a file in his home directory.

Bash sandboxing in Claude Code, which restricts where commands write and which hosts they reach, can be loosened from two directions. Developers can loosen it in their user settings at `~/.claude/settings.json` or with the `--settings` flag. Repositories can loosen it through their `.claude/settings.json` and `.claude/settings.local.json` files.

Managed settings, the organization's deployed policy, can lock only some of these settings. Setting `sandbox.network.allowManagedDomainsOnly` to `true` locks the allowed domains, for example, but developers can still add entries to `excludedCommands`. The director should plan for both groups: settings that can be locked and settings that stay open to additions.